**My tool lists members, pulls Compliance API records, and downloads a plugin inventory. Three sets of read scopes?** *I've been ticking boxes for ten minutes.*

One scope on an Enterprise Admin API key handles all three: `read:org_audit`. It lets the key call every read endpoint of Admin API user management, every read endpoint of the Compliance API, and every `GET` endpoint of the Plugins API.

The scope is read-only and intended for security audits, and only the Claude Enterprise primary owner can create a key that holds it. Its breadth includes content: where the Compliance API is enabled, it reads members' chats, files, projects, artifacts, and session transcripts. If your tool later needs the Spend Limits API or the analytics APIs, those require their own scopes.